# Audit Findings: Internal Wiki Page "How We Prompt Claude"

This audit compared the team's wiki page with Anthropic's current recommendations for learning to prompt Claude. Four entries need attention.

| Wiki entry | Finding | Action |
|---|---|---|
| "Start with our own tips list" | Wrong starting point | Point readers to "Prompting best practices" |
| "Hands-on learners must read the written guide first" | Too strict | Offer the GitHub tutorial as an entry point |
| "The tutorial is the final word" | Incorrect | State the precedence rule |
| No link for general craft | Gap | Add Anthropic's blog post |

**Finding 1.** Anthropic maintains "Prompting best practices" as the living reference for prompting Claude and tells developers to begin there. It covers prompting techniques and gives model-specific tuning guidance for Claude's latest models. The address is platform.claude.com/docs/en/build-with-claude/prompt-engineering/claude-prompting-best-practices.

**Finding 2.** People who learn interactively are free to begin with Anthropic's tutorials in place of the written guide. The example-filled one, which teaches prompt engineering fundamentals, is the GitHub repository `anthropics/prompt-eng-interactive-tutorial`. The wiki should note that it was written for Claude 3 models.

**Finding 3.** Because of that Claude 3 origin, the GitHub tutorial does not win disagreements. Wherever its advice differs from "Prompting best practices", follow the best practices page. Any wiki tip copied from the tutorial should be checked against that page and replaced if the two conflict.

**Finding 4.** The wiki has nothing for readers who want skills that reach past Claude-specific techniques. Anthropic's blog post "best practices for prompt engineering" (claude.com/blog/best-practices-for-prompt-engineering) serves that purpose and belongs under further reading.